**`ToolError` as the wrapper for member failures**

`ToolError` is what a member of a custom browser driver should raise (throw, in TypeScript) after catching an exception. A member is one browser action, such as `navigate`, in the beta browser toolset of Anthropic's Python and TypeScript SDKs. Give the `ToolError` text you wrote yourself. Without that step, Claude reads the original exception's message as `ClassName: message` (TypeScript: `Error: message`), and any local path inside it stays visible because the SDK doesn't hide paths in member error text.